**Accept, Reject, Edit, Defer: the four choices in `review-proposals` compared**

The `review-proposals` skill belongs to the Commercial Counsel plugin (`commercial-legal`) in Anthropic's anthropics/claude-for-legal repository. It tells Claude to present playbook update proposals from the playbook-monitor agent singly, each with its full proposal block, and to offer four options every time. The options fall into two pairs according to whether they can change the team's practice profile, the file at `~/.claude/plugins/config/claude-for-legal/commercial-legal/CLAUDE.md` that receives approved playbook changes.

| Option | What the skill tells Claude to do | Practice profile |
|---|---|---|
| Accept | Show the exact diff before writing | Changed only after the attorney explicitly confirms |
| Edit | Show the exact diff before writing | Changed only after the attorney explicitly confirms |
| Reject | Log the decision | Not modified |
| Defer | Log the decision | Not modified |

Choosing Accept or Edit does not by itself write anything. Under the skill's instructions, Claude must first display the exact diff, meaning the precise change that would be made to `CLAUDE.md`, and must then wait for the attorney's explicit confirmation before applying it.

Reject and Defer are treated alike as far as the profile is concerned. For either choice the skill has Claude log the decision and leave `CLAUDE.md` as it was.